**Is there a "give them everything" option for roles?**

*Hi! I'm new to administering our Claude Enterprise plan, and I'm building a custom role for our power users. There are so many toggles. Do I really have to flip each one?*

You don't. While creating or editing the custom role, go to the Capabilities tab and look at the Capability access option. Two choices grant capabilities in bulk:

- **All capabilities** grants the role every capability, including those in beta and research preview.
- **All generally available** grants the role every generally available capability.

Pick the first if your power users should get beta and research preview features too. A feature disabled at the organization level stays unavailable either way, because no custom role can grant access to it.